**Q: Our org's default environment is self-hosted, so I assumed PR Steward would just use it. Instead our pull requests get a comment that it hasn't started. Why?**

That assumption doesn't hold for self-hosted defaults. PR Steward can fall back to your Claude organization's default environment when none is set for it, but when that default is self-hosted, you need to make an explicit choice. Go to the **Claude Ship** page in your organization settings, and under **Where it runs** select either the self-hosted environment or a different one for PR Steward. Until someone makes that selection, pull requests can receive the comment saying that PR Steward hasn't started.